**Still waiting on a Linear token. Am I blocked on Managed Agents?**

*My agent will talk to Linear, but the API token won't arrive for a few days. Can I make any progress with Claude Managed Agents in the meantime?*

Yes, you can design both the agent config and the environment config without it. Credentials in Claude Managed Agents bind at session setup, through `sessions.create()`, and a session is a run of the agent. Until you reach that step, nothing has to be collected.

While designing, note each credential as it becomes relevant, such as the Linear API token that the Linear MCP server implies. Collect them once at session setup, where a smoke test exercises them.